**Q: My Zoom WebSocket keeps dropping and I only get a four-digit number back. What do those numbers mean?**

That number is the close code. The connection management reference in the websockets skill of the Zoom plugin, a partner-built Claude plugin in Anthropic's knowledge-work-plugins GitHub repository, lists five common ones with a suggested action for each:

| Code | Meaning | Action |
|---|---|---|
| 1000 | Normal closure | Clean shutdown |
| 1001 | Going away | Server shutting down, reconnect |
| 1006 | Abnormal closure | Network issue, reconnect |
| 1008 | Policy violation | Check token validity |
| 1011 | Internal error | Server error, retry later |

Only 1000 marks a clean ending. Codes 1001 and 1006 both call for a reconnect, 1008 points you at your access token, and 1011 means an error on the server side, so you should try again later.